Messages to Claude work fine in a podcast-notes tool, yet the new step that uploads transcripts with `POST /v1/files` lacks permission. The tool's IAM role on Claude Platform on AWS carries only the managed policy `AnthropicInferenceAccess`, and that explains the gap. The policy covers synchronous and batch inference plus read access, but it leaves out:

- file creation or deletion
- skill management
- user profile management
- workspace mutation
- encryption key management
- telemetry destination management
- every Claude Managed Agents write action (create, update, archive, delete, process, or rotate)

Uploading maps to the IAM action `CreateFile`, so the developer has to grant `aws-external-anthropic:CreateFile` separately in a custom policy. The same gap would appear if the tool tried to create a skill or update an agent.